The same donor-database key works when a charity's developer registers it by script with default placement, yet fails when a colleague enters it by hand in the Claude Console. The database's client posts the key as a form-encoded field, and the service answers with its own authentication error.

The difference is where the credential was made. In Claude Managed Agents (beta), an `environment_variable` vault credential created in the Console enables header injection only, whereas an API create call that omits `injection_location` enables header and body. With body injection off, the opaque placeholder passes through the payload unchanged, and the service refuses it.

Either enable body injection in the Console form while creating the credential, or update the existing one with:

```json
{"injection_location": {"body": true}}
```

Update fields merge individually, so header injection remains on.